# Case study: an analyst builds a report from a template with Claude for Word

An analyst has a company report template open in Word, a financial workbook open in Excel, and an afternoon to finish the draft. He uses Claude for Word, the add-in generally available on Pro, Max, Team, and Enterprise plans.

Before drafting, he fills in the add-in's Instructions field, found under Settings in the sidebar. The field is meant for tone and style conventions, preferences about document structure, and recurring workflow context. He enters "use formal tone". A colleague who writes research papers might enter "follow APA citation style" instead.

The figures he needs are in the workbook. Because Claude for Word shares context with Claude for Excel, PowerPoint, and Outlook, a single conversation can cover his open document, workbook, deck, and inbox.

He asks, "Populate the summary table with revenue, gross margin, and net retention for the last three years." The entries appear in place. The layout does not reflow, and the columns keep their widths. His next prompt is "Draft the Key Risks section with four risks in the template's style." Claude applies the template's heading and paragraph styles, so the new headings and bullets look like those already on the page.

The exchange grows long as he moves through the report. Auto-compaction handles this: when a conversation lengthens, the add-in compacts it into a new conversation automatically to avoid exhausting its context, which lets the whole workflow proceed as one session.

All of this activity belongs to his existing Claude account, and the usage limits on that account apply to his work in Word as well.